`PAT-US-001` is the example US patent entry in the register template of the `/ip-legal:portfolio` skill, part of Anthropic's claude-for-legal repository. It includes an `expiration_date`, which the template sets at 20 years from the earliest non-provisional filing, and an `entity_size` of large, small or micro, which drives USPTO fees.

```yaml
    expiration_date: "[YYYY-MM-DD]"   # 20 years from earliest non-provisional filing
    entity_size: "large"              # large / small / micro (drives USPTO fees)
```